**How do I configure Postgres credentials for the self-hosted Claude Managed Agents Compose stack? Do I have to think up a password?**

Two lines in `.env`, the file next to `docker-compose.yml`, cover the PostgreSQL database. They look like this inside the shell heredoc that creates the file:

```bash
CMA_PG_USER=cma_server
CMA_PG_PASSWORD=$(openssl rand -hex 32)
```

`CMA_PG_USER` names the database's role. It's required: leave it out and the stack doesn't start. `CMA_PG_PASSWORD` is the database password, and you don't need to invent one, because the shell runs `openssl rand -hex 32` and writes the generated value as the file is created. That's one reason `openssl` must be installed on the machine that runs Docker. If a `.env` from an earlier run is already there, keep it instead of creating a new one.